A vineyard's operations team standardized its Kubernetes Secret names last week. The next rollout of the stack that lets Claude read harvest records stalled, with the new pod stuck at `CreateContainerConfigError`.

In a Helm install of a Claude Enterprise MCP tunnel, that status sends you to the value `tunnel.connectTokenSecret` in `values.yaml`. It must name a Secret, and that Secret must have a key called `connect-token`.

So there are two things to verify. Confirm that the name in `tunnel.connectTokenSecret` matches a Secret that exists after the renaming, and confirm that the key inside it is spelled exactly `connect-token`. Don't postpone the fix: during a stalled rollout, the old pods keep serving only until they restart.